`/skill-name`, meaning a slash followed by the name of the skill, invokes a Claude Code skill directly instead of waiting for Claude to choose it. It works only for skills that are user-invocable. Direct invocation is a useful step when a skill (a `SKILL.md` file of instructions) isn't triggering on its own. If Claude Code doesn't recognize `/skill-name` either, the next thing to check is whether Claude Code refused the skill's name.